**Troubleshooting Claude design systems**

A Claude design system holds the colors, typography, components, and layout patterns that Claude applies to new designs and decks.

**Design systems aren't available on an Enterprise plan.** The beta is on by default for Pro, Max, and Team, but Enterprise starts with it off. An owner needs to turn on Design systems in Organization settings > Artifacts. Standalone Claude Design at claude.ai/design has a separate setting of its own.

**A migrated design system looks untidy.** Design systems brought over from claude.ai/design (through "Migrate team design systems" in the banner of the sidebar's "Design" tab) may need cleanup. Click "Let Claude clean it up" in the banner on that design system, and Claude tidies its guide, tokens, and components.

**The extracted design system doesn't capture the brand.** Upload additional or different assets. Real examples help more than specs alone: a finished landing page or marketing site conveys a brand's feel better than a color palette by itself.

**The brand has changed since setup in Claude Design.** Go to Claude Design organization settings and click "Open" beside the design system. Then click "Remix" in the upper right corner, and work with Claude in the chat interface that appears on the left side of the window.

**Tab skips the live component previews.** This is a limitation: the previews can't be reached with Tab, so they can't be operated from the keyboard. Each component's name and notes can still be read. For the rest of the view, Return on a section in the list moves into it, Cmd+F6 (Ctrl+F6 on Windows) switches between the list and the section, and Cmd+Z (Ctrl+Z on Windows) undoes a change outside a text box.